**Q: Suppose a new law turns out not to cover a company at all. I'd expect the privacy-legal reg-gap-analysis skill to skip the long write-up. Is that so?**

Yes. When the regulation doesn't apply, the reg-gap-analysis skill in the privacy-legal plugin of Anthropic's claude-for-legal repository reduces the whole gap analysis to one line:

"Doesn't apply. Here's why: [reason]. No action needed."

The skill names three ways a regulation can miss a company: the jurisdiction is wrong, the company falls below the regulation's threshold, or the regulation covers a different sector. The `[reason]` placeholder is where the explanation goes, so the short result still says why the regulation was ruled out.